**I'm new to this. Say a file in Folder gets edited and I want the earlier copy back. Does the Folder plugin for Claude handle that, and what else can it do with my files?**

Restoring an earlier copy falls under `folder-files`, one of the skills in the Folder plugin in the Claude Marketplace. Its description includes seeing a file's history and putting a version back. The same skill covers the everyday work of finding, reading, saving and editing files in Folder, and it covers bringing in a file from a link or from the computer. The listing says to use it when the person asks about one of their files or asks to save one.